`claude_artifact_moved` is the Compliance API activity, returned by `GET /v1/compliance/activities`, for a Claude artifact that was moved into a folder, out of a folder or from one folder to another. It applies whether the owner or another person made the move, and whether or not a folder is shared. One gap exists: an artifact that leaves its folder as part of a different event, such as the artifact's own deletion or the erasure of an account, might not be recorded as a move.